A tutor running an after-school math program looks over a generated practice set of twenty problems, each ending in a blank for a number. Her students could fill every blank without showing whether they understand why their method works.

The rubrics in Anthropic's k12-teacher-skills repository, co-developed with Learning Commons, have a check for this in the Rigor (`R`) bucket, which evaluates whether an output keeps grade-level cognitive demand. The check is called "critical thinking demanded." It requires at least one task or prompt that makes students explain reasoning, evaluate a strategy, or connect representations, not just produce a correct answer.

The threshold is one such task, and any of the three kinds meets it. Her set has none, so it falls short until it includes, for instance, a prompt asking students to explain how they reached an answer.